**Q: In the Compliance API's Code Artifacts list, how do I tell which version of an Artifact other people see?**

Match the Artifact's `published_version_id` against the `id` values in its `versions` array. Each `versions` entry returned by `GET /v1/compliance/apps/code/artifacts` holds `id`, `created_at` and `name`, and the version `id` is an opaque string. In Anthropic's example response the two values match:

```json
{
  "published_version_id": "1741803761-9f3a",
  "versions": [
    {
      "id": "1741803761-9f3a",
      "created_at": "2025-03-12T18:22:41.123456Z",
      "name": "Team dashboard"
    }
  ]
}
```

`published_version_id` names the version that the owner pinned for non-owner readers, or otherwise the owner's latest. When `read_mode` is `owner`, no non-owner sees any version. Only roughly the 20 most recently published versions are retained. For a Claude Doc or a Claude Sheet, `published_version_id` is null and `versions` is empty.